Subclasses of `anthropic.APIError` are what the Anthropic Python SDK raises for connection failures and for 4xx or 5xx responses alike. Two of them mark the split. `APIConnectionError` means that the SDK couldn't reach the API or that the request timed out. `APIStatusError` means that the API returned an error response.

```python
import anthropic

client = anthropic.Anthropic()
try:
    client.messages.create(
        max_tokens=1024,
        messages=[{"role": "user", "content": "Hello, Claude"}],
        model="claude-opus-5-6",
    )
except anthropic.APIError as e:
    print(type(e).__name__)
```